Whether AI assistants name a brand, cite it or recommend it when its buyers ask their questions is something a business can look into from Claude. The Claude marketplace listing for the Hermoso SEO & AI Search plugin says that the plugin shows this. The same listing adds a page-level check, stating that the plugin can "audit any page for search and AI answers".